**New to this, so bear with me: when I hook Claude up to Ceviche, how does it log in, and how much of our fund's data does it get to look at?**

You sign in with your own Ceviche account. Ceviche MCP is the read-only connection that lets Claude answer questions about a team's books in Ceviche, the finance operations platform for venture funds and fund administrators. On how much is visible, Ceviche's listing in the Claude marketplace states: "Claude sees exactly what you can see in Ceviche, and nothing more." By that account, Claude's view matches the view of the person who signed in, so records your account cannot see in Ceviche are not visible to Claude either.